`$client->beta->vaults->credentials->update` rotates a credential kept in a vault, the MCP credential store of Claude Managed Agents (beta). In the PHP SDK, the credential ID comes first as a positional argument, followed by the named arguments `vaultID` and `auth`. The `auth` array states `type` again and carries the new token values. One occasion for this call is the completion of a token refresh.

```php
$client->beta->vaults->credentials->update(
    $credential->id,
    vaultID: $vault->id,
    auth: [
        'type' => 'mcp_oauth',
        'access_token' => 'xoxp-new-...',
        'expires_at' => '2026-05-15T00:00:00Z',
        'refresh' => ['refresh_token' => 'xoxe-1-new-...'],
    ],
);
```